`cert-renew` pods of the Claude Enterprise MCP tunnel Helm chart need two connections allowed in a cluster with default-deny egress: DNS and the Kubernetes API server. `setup` pods need those two plus a third, which is either `api.anthropic.com` on port 443 or the forward proxy. Both names are values of the `app.kubernetes.io/component` label, and the operator writes these rules, selecting the pods by that label.